Outdated instructions, the same rule stated twice, and two directions that conflict are all problems found in the text of a Claude API prompt. When a developer wants a shorter wait and that text is what needs to change, the tool for finding such instructions is the `prompt-audit` subcommand of the `/claude-api` skill. It supplies pattern tables and a keep list to check the prompt against. Any edit that comes out of the review remains a proposal until an eval and a timing measurement support it.